An operations lead at a small online shop has been told to "get Coinbase set up with Claude." He isn't sure which of Coinbase's products applies, and his request might touch more than one of them. He needs to know where to begin.

In the Coinbase plugin from the Claude marketplace, the skill named `coinbase` is the starting point. Its job is to find the right Coinbase product and load that product's workflows. The listing says to start there for Coinbase setup, for product selection, or for requests that could use more than one product, and his situation involves all three.

The `coinbase` skill does not make the connection itself. Product-specific skills handle connections. The plugin's other skill, `coinbase-mcp`, is the one that connects the hosted Coinbase MCP through native OAuth.